**Judged and refused, or never checked?**

An editor tells Sofia, the newsroom's systems administrator, that Cowork keeps refusing actions while set to **Automatically approve** (Auto mode, where a classifier decides tool calls). Sofia needs to know whether the classifier objected or the check broke.

With OpenTelemetry monitoring (Team and Enterprise plans), she reads `classifier_verdict` on the `tool_decision` event, sent by Claude Desktop 3.1623.0 and later:

- `"allow"`: the classifier approves the call.
- `"block"`: the classifier blocks the call. A check that fails partway through can also end here.
- `"no_verdict"`: the check runs but gives no usable verdict, so Cowork denies the call.
- `"unavailable"`: the check can't run or can't finish, for example because the request to the classifier fails, so Cowork denies the call.

A `"block"` alone doesn't prove the classifier objected.